**Signing in before a plugin's server works in a Claude Desktop on 3P chat**

A user of Chat in Claude Desktop on third-party (3P) may need to complete an OAuth sign-in before Claude can work with a server that arrived with a plugin. The step applies when that server demands OAuth. Such servers are remote MCP servers in plugins: a marketplace plugin or a user-added plugin bundles one, and Claude can reach it in any Chat conversation where that plugin is loaded.